**Why today's numbers fail and last week's numbers move**

Two things puzzle Marta, who maintains a morning dashboard for a design agency. Her job errors when it asks for today's count of Claude artifacts, and a total she stored on Monday comes back slightly different when she checks it again on Thursday.

Both symptoms match how the Claude API's Get Artifact Activity endpoint (`GET /v1/organizations/analytics/artifacts`) publishes data. A day's figures are typically available with a 1-day lag, and the lag varies by query. When the `date` is too recent, the error names the latest available day, so her job can read that day and request it instead. Figures may also be revised by a few percent over the following days. Marta should re-fetch recent days and overwrite the stored values instead of treating the first result as final.